Up-front thinking, meaning thinking that precedes the response, can be removed on Claude Sonnet 5.5 (`claude-sonnet-5-5`), where adaptive thinking is otherwise the default. The `disabled` type is the wrong tool, since Claude Sonnet 5.5 returns a 400 error for it. The Claude API request needs an `effort` level (set in `output_config`) no higher than `high`, so `xhigh` and `max` are out. It also needs a `thinking` object containing only `type`, with nothing such as `display` beside it. The value for that `type` is `between_tools`, giving `thinking: {"type": "between_tools"}`.